Samuel moved from a Mac to a Linux workstation and copied his Claude Code settings across. His file lists a socket path under `sandbox.network.allowUnixSockets`, yet sandboxed commands now fail to connect to that socket.

Claude Code ignores that list on Linux and WSL2. The sandbox on those platforms uses a seccomp filter that blocks `socket(AF_UNIX, ...)` calls and can't inspect socket paths, so it can't honor a per-path list. The key that permits Unix sockets there is `sandbox.network.allowAllUnixSockets`:

```json
{
  "sandbox": {
    "network": {
      "allowAllUnixSockets": true
    }
  }
}
```

This grant is much wider than Samuel's single path. It opens every Unix socket, the Docker socket included, and that socket can give a sandboxed command control of the host.